**Is it safe to treat a project tags `404` as "project deleted"?**

*When the Admin API's project tag endpoints return `404`, I drop that claude.ai project from our cost-code table. Not found means gone, surely?*

That inference is unsafe, because projects that still exist can return `404` too. Known cases include:

- Projects protected with trusted devices
- Deleted projects
- Projects owned by other organizations
- Projects that claude.ai creates for one of its own features

A project protected with trusted devices, for example, can be in place and still produce the error. The list is also incomplete, so other projects may respond the same way. Flag the row for review before you remove it.

This applies to the beta Admin API for project tags, the labels that eligible Claude Enterprise organizations use to classify usage and cost.